Ben builds a math-tutoring app that streams Claude's answers to students. While the model is still reasoning, he wants to display a small progress counter, and he currently fakes it with a stopwatch.

The thinking-token-count beta gives him real numbers to work with. The Anthropic Python SDK added support for it in version 0.104.0, released on 2026-05-21. With this beta, thinking block deltas, the incremental pieces of a thinking block that arrive during streaming, carry estimated tokens.

Three conditions apply. Ben needs SDK version 0.104.0 or later, the feature was added as a beta, and it concerns streamed responses. The figures are estimates, so he labels his counter as approximate and drives it from the values in the thinking block deltas instead of from elapsed time.